Marcus leads a five-person bookkeeping practice and is wary of adding another tool to Claude. Before trying one, he wants to check whether its intended uses overlap with his week, which is mostly morning check-ins, meeting recaps and messages to clients.

The Jetpost listing in the Claude marketplace answers this with a "Great for" line. It recommends the plugin for daily standups and status updates, meeting notes, project briefs, research write-ups, client updates, team announcements, and AI handoffs between Claude, ChatGPT and other assistants. Marcus's three routines correspond to daily standups, meeting notes and client updates. The plugin's features connect to those uses: it sends notes to teammates' Jetpost inboxes from the chat, turns conversations into formatted docs, and shares notes by email with people who have no account. The recommendation is the listing's own claim about the plugin.